While writing tests for a podcast-research agent on Claude Managed Agents, a developer needs a sample of what a declined turn looks like. So far the fixture is a guess, pieced together from one log line.

The Claude API reference defines the real shapes under `beta/sessions/events`. Two types there cover refusals, which occur when a safety classifier declines a request: `beta_managed_agents_session_refusal` and `beta_managed_agents_session_refusal_stop_details`. Fixtures should take their fields from those two definitions.

A refusal ends the turn, the session goes idle, and the `session.status_idle` event reports it. Three cases belong in the tests. In the first, only `stop_reason.type` is `refusal`. In the second, only `stop_details.type` is `refusal`. Both must count as refused, because either field can be the only sign. The third is a turn that wasn't refused, where `stop_details` is always `null`.